At a biotech startup, developers who asked for "opus" or "sonnet" got nowhere, because the company's provider routed only its own model IDs. Amara, the platform administrator, had pinned a cheat sheet of the full IDs in the team channel.

For third-party (3P) deployments, Claude Desktop v1.13576.0 (2026-06-16) added two fields to entries in the managed `inferenceModels` setting: `anthropicFamilyTier` and `isFamilyDefault`. The problem they solve is that tier shortcuts like opus and sonnet otherwise resolve to canonical model names, which the provider may not route.

Amara uses these fields to tag each configured model in `inferenceModels` with the Claude tier that it stands in for. After tagging, the tier shortcuts resolve to the model IDs that she configured, and developers can use the short names instead of the cheat sheet.